The `morning-plant-pulse` skill (Claude for Manufacturing plugin) completes its run even when last night's export did not land, and it states the gap at the top. It treats a missing export as a finding, not an exception. A publish that fails is a gap of the same kind: the run falls back and says so. The skill's reasoning is that silence, stale data and a crashed run all read the same way to a supervisor at 6am: nothing to look at.